**`agent_id` and `agent_type` on tool hook inputs (Python Agent SDK)**

`agent_id` and `agent_type` are optional string fields on three hook input types in the Python Agent SDK (`claude-agent-sdk`): `PreToolUseHookInput`, `PostToolUseHookInput` and `PostToolUseFailureHookInput`. `agent_id` is the subagent identifier and `agent_type` is the subagent type. Both are present when the hook fires inside a subagent, and all three types declare them as `NotRequired`.

```python
# Declared in all three tool hook input types
agent_id: NotRequired[str]
agent_type: NotRequired[str]
```